**Data handling for workload authorization grants**

Workload authorization grants, the beta Claude Managed Agents feature for calling MCP servers under an agent's own identity, are not eligible for zero data retention (ZDR). The exception is self-hosted Managed Agents under Legacy ZDR. Sessions are stateful resources, and transcripts persist until you delete them. The feature is also not eligible for HIPAA, a status that applies to all Managed Agents sub-features. The applicable endpoints are `/v1/agents`, `/v1/sessions` and `/v1/environments`.